A wait of as much as 30 seconds can follow clicking **Add** for an AWS KMS key in Claude Enterprise, while the customer-managed encryption key (CMEK) is checked. An unsuccessful attempt ends in **The encryption key couldn't be added.** A successful one means that data written from that point forward is protected by the key, and it is announced with **Encryption key configured.**